**How the workspace header reaches Bedrock from `ant`**

Switching the Claude Platform CLI, `ant`, to Amazon Bedrock turns off some request settings: `ANTHROPIC_BASE_URL` is not used and `ANTHROPIC_CUSTOM_HEADERS` is not applied. The `anthropic-workspace-id` header is different, because it is still sent on Bedrock requests. Its value comes from the `ANTHROPIC_WORKSPACE_ID` environment variable or from the matching command-line flag, `--workspace-id`.